Production readiness, for a Claude ticket routing prompt, is determined by evaluation. The prompt is deployed in a test production setting and run on test cases developed beforehand, and its performance is judged against success criteria and thresholds established earlier. Testing and optimization are often required before a prompt reaches that point, and it is hard to know how well one works without this step.